An error message, copied word for word, is usually the fastest way back to an old conversation. For a developer of a coffee-roastery subscription site, it fails: she pastes the payment error into Claude's search and gets no match, though she knows that Claude discussed it in a Cowork session that ran in the cloud.

Her company is a Claude Enterprise organization with a customer-managed encryption key (CMEK), its own key for encrypting Claude data. In that setup, Cowork sessions in the cloud aren't indexed, so search matches only their titles. Cloud runs of scheduled tasks are included, which means text inside those runs can't be found by search either.

Rewording the error won't help. She should search for words likely to be in the session's title, such as "checkout" or "renewal billing," then open the session and read through it for the error.